A music festival assigns volunteers to shifts through an agent that makes many tool calls. Its developer inspects how the conversation ended only after the last turn, by which time any bad assignment has been written.

With the streaming beta tool runner in the Claude TypeScript SDK, `stop_reason` is checked on every turn, after `finalMessage()`. The loop stops on `refusal` or `schema_enforcement_failed`. When the turn holds a tool call, it also stops on anything except `tool_use` or `pause_turn`:

```typescript
for await (const messageStream of runner) {
  const message = await messageStream.finalMessage();
  const hasToolUse = message.content.some((b) => b.type === "tool_use");
  if (message.stop_reason === "refusal") break;
  if ((message.stop_reason as string) === "schema_enforcement_failed") break;
  if (hasToolUse && message.stop_reason !== "tool_use" && message.stop_reason !== "pause_turn") break;
}
```

The check matters because a truncated input can pass schema validation, and `@anthropic-ai/sdk` releases before 0.121.0 run that turn's tools anyway. A truncated text-only answer is just returned.